**Q: We already consume the Compliance API's Activity Feed, and I was hoping to fire an alert whenever somebody adds or changes a scheduled task. What event should I be watching for?**

No event exists for this. The Compliance API's Activity Feed does not record when a user creates a scheduled task, edits one, or deletes one, so an alert built on the feed would never fire for those actions.

Polling for task changes isn't a workaround either, because no Compliance API endpoint lists or retrieves scheduled tasks. For Claude Enterprise organizations, the remote session list (the list of sessions that run in the cloud) does return cloud runs of Cowork scheduled tasks. That list gives you the sessions from runs and isn't a record of task changes.